Asana, the work management platform, found that the biggest challenge for teams in a world of disconnected teams and tools was coordination of work, meaning questions like who is doing what by when, and why. Anthropic's customer story explains that Asana lets teams connect the goals set at the top of an organization to the strategic portfolios put in place to achieve them, and further down to cross-functional projects and individual tasks.